If a project is built on Claude Haiku 5.5 and its developers want Anthropic's detailed documentation of the model, the link to open is https://www.anthropic.com/document/claude-haiku-5-5-system-card. The path starts with `/document/` and writes the version as `5-5`. What opens there is the model's system card, titled Claude Haiku 5.5 System Card.